# Troubleshooting: Claude Code Review didn't start on a pull request

**Symptom:** A GitHub pull request in a repository that uses Claude Code Review got no review.

**Look for a tip comment first.** When no review starts, Claude can post a short comment that says why and what to do next. These comments come from the **Show tips on pull requests** setting, which is on by default. If it has been turned off, no tip appears.

| Cause | What the tip explains |
| :- | :- |
| The repository is set to Manual | How to request a review with a comment |
| The pull request comes from a fork | That a maintainer can request the review |
| A bot commented `@claude review`, or someone without write access commented it on someone else's pull request | Who can request a review |
| The GitHub organization isn't linked to your Claude organization | That reviews are paused, and how to link it |

**Check whether the pull request is a draft or from a fork.** A repository's **Review runs** setting is **Once after PR creation**, **After every push**, or **Manual (@claude review)**, and under all three, automatic reviews skip drafts and forks. Changing the setting won't help. Someone with write access to the repository can comment:

```
@claude review
```

The request works on drafts and on pull requests from forks, and the review is billed to the organization.

**Check for a Claude Approvals policy file.** In a repository that has one, automatic reviews can stop. The same file can account for the opposite surprise, since reviews can also start that **Review runs** wouldn't have started.